**The `"error"` value of `prefix_mismatch_behavior` in an ordinary conversation**

The `"error"` value of `prefix_mismatch_behavior` led to 400 responses when earlier request content was edited in Anthropic's November 9, 2026 test on the Claude API. With adaptive thinking on Claude Opus 5.5 and Claude Fable 5.2, a conversation that had never been compacted was edited in three ways: a tool was added to `tools`, the system prompt was reworded, and a text block was removed from an earlier user turn. Each edit got the 400 error. The sample was small, with one conversation of each kind per model.